Setting a spending cap and then confirming it takes two statements in Python with the Claude Managed Agents beta. The first creates the session with a ceiling of 125 US cents, which is $1.25 of list cost. The second prints the ceiling from the session object that came back.

```python
session = client.beta.sessions.create(
    agent=agent.id,
    environment_id=environment.id,
    budget={"type": "limit", "max_list_cost": {"amount": "125", "currency": "USD"}},
)
print(session.budget.max_list_cost.amount)  # 125
```

The cap goes in through `budget` and is read back from `session.budget.max_list_cost.amount`. Amazon Bedrock requires changes to most samples of this kind.